**Two of our Python services call Claude, one on `anthropic` 1.x and the other on 2.x. Are they speaking the same API version?**

They are not. In Anthropic's Python SDK, the package's major version decides which dated Claude API version goes out with each request. The service on 1.x sends `2023-06-01`, and the service on 2.x sends `2026-10-21`.

So the quickest way to learn which API version a service uses is to find its SDK major version. Run this inside each service's environment:

```bash
python -c "import anthropic; print(anthropic.__version__)"
```

A result beginning with `1.` means `2023-06-01`, and one beginning with `2.` means `2026-10-21`. Bringing the first service up to 2.x is an API version migration, not just a package bump.